**Is a custom tool in Claude Managed Agents like the built-in `bash` tool, just with my schema, so it also runs in the session's container?**

No. Custom tools are the client-side kind, so your application executes them and Anthropic never does. When the agent wants one, the session emits an `agent.custom_tool_use` event that holds the tool's inputs. Your code reads the event's `evaluated_permission`, runs the tool only if the call is allowed or you approved it, and replies with a `user.custom_tool_result` event. The session moves on after every blocking call has been resolved. With async tools, the session can stay `running` while your application works on a call.